Aiko handles both the finances and the code for a small online tutoring service. She has started a search for money-saving work with Claude Code's `/big-bets` command, which is in public beta on some plans and unavailable in organizations with the HIPAA configuration. She realizes that her code says little about what the service actually spends or how customers use it.

She can give Claude more to work with. After the run's cloud session starts, Aiko opens it and attaches the project's bills and usage data, which helps Claude find more jobs. Claude can also draw on the connectors she has already set up. To direct Claude to a particular connector, she sends a message in that same session naming it.